**Reading what a delegated job asked for**

Diego runs a data-migration bot and wants a log line whenever it passes work to a helper: what the job was, which model was picked and how much effort was requested. He has been printing raw JSON and guessing which keys always appear.

The TypeScript Agent SDK defines this payload as `AgentInput`, the input of the built-in `Agent` tool, which launches a new agent for complex, multi-step tasks. Only the `description` and `prompt` strings are required. The optional fields are `subagent_type`, `name`, `run_in_background`, `model` (`"sonnet"`, `"opus"`, `"haiku"` or `"fable"`), `effort` (`"low"`, `"medium"`, `"high"`, `"xhigh"` or `"max"`) and `isolation` (`"worktree"` or `"remote"`). The `team_name` field is deprecated and ignored, so Diego leaves it out of his log.

```typescript
import type { AgentInput } from "@anthropic-ai/claude-agent-sdk/sdk-tools";

function summarize(input: AgentInput): string {
  return `${input.description} model=${input.model ?? "unset"} effort=${input.effort ?? "unset"}`;
}
```